"Capability declarations: hints or contracts" is a discussion topic that the Model Context Protocol (MCP) Security Interest Group shares with the Tool Annotations Interest Group. It asks whether capability declarations should be treated as hints or as contracts. The status of the topic is "Open", and it has no champion assigned.